An IT operations lead named Farah has several keys in her vault and needs to give one to a nightly job that inventories where her company's Claude Plugins are stored. She isn't sure which key works or how to send it.

The job calls List Plugin Marketplaces (`GET /v1/organizations/plugin_marketplaces`) in the Claude Plugins API, passing the key as a bearer token:

```bash
-H "Authorization: Bearer $ANTHROPIC_API_KEY"
```

Two kinds of credential are accepted. One is an Admin API key with the `read:plugins` or `read:org_audit` scope. The other is a Compliance Access Key with the `read:compliance_org_data` scope, which is accepted only while the Compliance API is enabled. Farah picks an Admin API key with `read:plugins`. The endpoint is for Claude Enterprise organizations only, not Claude Platform (Claude Console) organizations or those with HIPAA readiness enabled.